`instanceof Anthropic.BadRequestError` is the test that keeps a TypeScript `catch` block narrow when a Claude Managed Agents (beta) client answers custom tool calls while following dynamic workflow runs. A 400, which the server can return once it has archived the call's thread, is logged and skipped. Any other error is thrown again:

```typescript
try {
  await client.beta.sessions.events.send(session.id, {
    events: [{
      type: "user.custom_tool_result",
      custom_tool_use_id: event.id,
      content: [{ type: "text", text: result }],
    }],
  });
} catch (error) {
  if (!(error instanceof Anthropic.BadRequestError)) throw error;
  console.log(`Answer to ${event.name} refused: ${error.message}`);
}
```